A university's new web coordinator has been asked to add a page for an open day. He doesn't yet know how the Agility CMS site is laid out, where the page should sit, or what the existing event pages contain.

The `build-pages` skill, part of the Agility CMS plugin for Claude, explores and changes the page structure of an Agility CMS site. It is meant for requests such as seeing the page tree or sitemap, reading a page, creating a page or folder, and adding components (also called modules) to a page. Those tasks line up with what the coordinator needs. He can ask Claude to show the page tree, then to read an existing event page so that he sees how it is put together. Next he can ask for a new page, or a folder to hold it, and have components added to that page.